When someone asks for camera control in the Zoom Video SDK for Web, the app is notified with a payload holding a numeric `userId` and a `displayName` string. It may also contain the number `currentControllingUserId` and the string `currentControllingDisplayName`, but both are optional and can be absent. In the events reference of the partner-built Zoom plugin for Claude, this notification is the `far-end-camera-request-control` event.

```javascript
client.on('far-end-camera-request-control', (payload) => { /* handle */ });
```